**Why a long report can exceed the tenant usage key rate limit**

One report can use up a full minute's allowance when its results span many pages. In Claude for Government, fetching six pages from the Analytics API with a tenant usage key means sending six requests, which is the most allowed per minute across a tenant's usage keys. These beta keys read usage and estimated cost for the tenant's organizations. A script that fetches pages faster than the limit permits gets a 429 error.